A contract attorney uploads a folder of case documents, some of which came from the opposing party, and expects Claude to start sorting right away. Under the privilege-log-review skill in Anthropic's claude-for-legal repository (litigation-legal plugin), Claude is told to ask a question first: "Were any of these documents obtained through disclosure or discovery in legal proceedings?"

If the answer is yes, use restrictions may apply, so Claude seeks this confirmation: "This use is within the proceedings in which the documents were disclosed, or I have permission / consent, or the documents are now public."

When the attorney cannot confirm one of those, the skill has Claude flag the issue: "⚠️ Disclosed documents may have use restrictions. Confirm this use is permitted before proceeding." The attorney can prepare by checking where each document came from.